**How do I delete a Message Batch in the Claude API?**

Send a `DELETE` request to the batch's own path. The endpoint is called Delete a Message Batch, and it deletes the Message Batch (a batch of Message creation requests) whose ID you put in the URL:

```
DELETE /v1/messages/batches/{message_batch_id}
```

Watch the HTTP method, because the same path serves another purpose under `GET`, where it retrieves the batch and can be used to poll for completion. Deletion also has its own endpoint apart from cancellation, which is `POST /v1/messages/batches/{message_batch_id}/cancel`. To delete a batch, use `DELETE` with no suffix after the ID.